The sign-in code for a knitting-pattern library is half written when its maintainer looks at the connector's listing and sees that it is a Community listing. She wants knitters who are new to the library to get an account while adding the connector in Claude.

Sign-up from a connector depends on the listing as well as the code. It requires a Verified listing, and a Community listing doesn't qualify. That Verified listing must be published, and it must have one server address. A draft listing or one with several addresses falls short.

Her next job is to get a Verified listing for the connector, publish it and confirm that it names a single server address. The feature is part of signing in with Claude, a Beta Service that might not be suitable for production use.